**Async tools session, Claude Managed Agents: is the event after a tool call always its result?**

It isn't. With async tools turned on (Managed Agents is in beta), the agent keeps working while a call runs, and unrelated events can land between the call's event and its result event. One possible order, where `E1` is the ID of the call's event:

```text
agent.custom_tool_use      E1, deploy
session.status_idle        requires_action, event_ids: [E1]
session.status_running
user.message               "While that runs, draft the release note."
agent.message              the draft
session.status_idle        requires_action, event_ids: [E1]
session.status_running
user.custom_tool_result    E1
```

Six events separate the call from its result here. Pair results with calls by ID, never by position on the stream.